**Seeing changed files and line counts without leaving Claude Code**

To check which files have changed and how many lines each one gained or lost, type `/diff` in a Claude Code session. With the classic renderer active, the result is a bordered block drawn above the prompt. Its baseline is `HEAD`, or whichever comparison you most recently picked for this repository in the diff panel that fullscreen rendering provides. Claude Code calls this block the diff dialog, and you close it when you finish reading. It comes from the built-in mod `cc-plugin-diff`, so a session with that mod disabled shows an earlier viewer.